Two details inside the request body set a minimal beta Claude API call in C# apart from a regular one: it states which beta flag applies, and it wraps the user's text in a beta message type. With the Anthropic C# SDK, the flag string goes in a list assigned to `Betas`, and the message is a `BetaUserMessageParam`, not a `UserMessageParam`. The real flag replaces `<beta-flag>`.

```csharp
using Anthropic;
using Anthropic.Models.Beta.Messages;

AnthropicClient client = new();

var response = await client.Beta.Messages.Create(new MessageCreateParams
{
    Model = "claude-opus-5-6",
    MaxTokens = 4096,
    Betas = ["<beta-flag>"],
    Messages = [ new BetaUserMessageParam { Content = "..." } ],
});
```